**Choosing a speed and seeing the spending cap**

Lucía builds a live quiz app on the Claude API. She wants to state a speed on her message requests and record the speed reported with each one's usage. Her cofounder separately wants a dashboard showing the monthly meeting how much their Console organization is allowed to spend at its usage tier.

Both needs were met by version 0.135.0 of the Anthropic TypeScript SDK, released on 2026-10-15. It added the `speed` parameter and `usage.speed` to Messages, so Lucía sets `speed` on a request and logs `usage.speed` beside her other usage figures.

The release also began returning a Console organization's usage-tier spend cap as a spend limit. That entry is read-only, so the cofounder's dashboard can display the cap but should not offer a control for editing it.